**Q: I'm new to our GitHub admin setup. We made the Claude Approvals check mandatory a while ago. Do I have to change anything in GitHub before switching the feature off?**

Yes. Stop requiring the check first. Claude Approvals reports its result on pull requests as a check named **Claude Approvals**, and GitHub can list that check as required in two places: branch protection rules and rulesets. Go through each rule and each ruleset and remove **Claude Approvals** from its required checks, including those for branches other than the default branch.

This is the second of four steps. Before it, turn on **Dismiss stale pull request approvals when new commits are pushed** where GitHub requires approvals. After it, turn Approvals off, then dismiss Claude's approving reviews on open pull requests.